**How can I see when Claude Code actually reads my rules files?**

I always thought CLAUDE.md and rules were read once at launch. Also, can I catch settings edits mid-session?

**Answer:** Loading is not limited to launch. The `InstructionsLoaded` hook event fires whenever a CLAUDE.md file or a `.claude/rules/*.md` file is loaded into context. That happens at session start and again when files are lazily loaded later in the session, so a hook on this event reveals both cases.

Edits to settings belong to another event. `ConfigChange` fires when a configuration file changes during a session. In short, `InstructionsLoaded` reports instructions entering Claude's context, while `ConfigChange` reports configuration changing while Claude Code is running.